A startup founder plans to let the developers who built his security product try to break it the week after launch, and his notes on abuse risks live on a whiteboard.

For a Constrained Offering (a constrained product approved through the Cyber Verification Program) at the Specialized Access tier, the Anthropic Cyber Defender Program Requirements, version 1.0, effective November 16, 2026, require a penetration test before general availability and a written threat model. The tester must be a qualified independent third party or an internal red team independent of the builders. Anthropic provides the scope, which includes attempts to obtain unconstrained model access. All High and Critical vulnerabilities must be remediated first, and Anthropic receives the executive summary, in-scope findings and remediation evidence before general availability. The threat model maps foreseeable misuse vectors to preventive and detective controls, and is updated at least annually and before any material change.